The `/portfolio-status` skill in Anthropic's litigation-legal plugin instructs Claude to end with a next-steps decision tree, customized to the rollup it just produced. Five default branches are the starting point, not a lock-in: draft the X, escalate, get more facts, watch and wait, and something else. The lawyer picks among the options. Closing advice, one or two sentences on what to look at first, is included only if something truly stands out.